Marco maintains a Model Context Protocol (MCP) server that gathers research articles, and he wants it to produce a summary of what it finds. His workaround has the server calling a language model directly, which leaves him paying for every user's summaries and maintaining the model-calling code himself.

Sampling is the MCP feature built for this case. With sampling, an MCP server requests a language model call through the client that is connected to it, instead of making the call on its own. That shifts the AI costs and the complexity from the server to the client. In Marco's design, the server would collect the articles and then ask the connected client for the model call that summarizes them. The Claude Academy course "Model Context Protocol: Advanced topics" covers sampling with an interactive walkthrough of the flow.